**Is there a worked example of using Claude to write up an outage after the fact? I run an on-call rotation and don't have an afternoon to spend learning a new workflow.**

Yes. Claude Academy has a use case called "Draft the incident postmortem," built on Claude Cowork and aimed at engineering teams. It is listed as taking about 10 minutes, so it won't eat your afternoon. The workflow starts from your incident channel and produces three things: a timeline, a root cause, and action items. Along the way it covers an optional Engineering plugin, connectors for Slack, PagerDuty and (optionally) Datadog, a working folder that holds your postmortem template, and a prompt you can copy into Claude and adapt to your own incident.